**Q: We spent ages building our Claude Tag bundles. If we drop an old Slack workspace, do they vanish with it?**

They stay. A Claude Tag bundle is owned by your Claude organization rather than by any one Slack workspace, so disconnecting a workspace leaves your bundles in place, and you can go on adding them to other workspaces and channels.

What does get removed is each binding that attached a bundle to the disconnected workspace or to its channels. Those bindings are deleted together with the workspace's scopes (its workspace and channel settings) and their instructions, and that deletion can't be reversed.